A Cowork project can be created from the working folder used for prototyping in Claude Cowork, meaning the local folder that holds the spec, component library export, tokens and sample content. Creating the project keeps the component library and the team's conventions attached. It is recommended for people who build clickable HTML prototypes regularly.